A fitness studio owner offers recorded classes through Zoom Events and asks her developer for two things: a list of who has signed up to watch, and a way to sign people up and change the signup form's questions.

The developer checks the classic OAuth scopes reference in the partner-built Zoom plugin for Claude, kept in anthropics/knowledge-work-plugins. Registration for a VOD (on-demand video) channel is split across read and write scopes, which are the named permissions an app requests. `zoom_events_vod_registration:read` and `zoom_events_vod_registration:read:admin` are associated with List VOD Registration and Get VOD Registration Questions. `zoom_events_vod_registration:write` and `zoom_events_vod_registration:write:admin` are associated with VOD channel registration and update VOD channel registration questions. Because her request spans both groups, the developer picks a read scope for the signup list and a write scope for registering viewers and editing questions.